Carlos, a product manager, must show colleagues how Claude handles a web page when given plain instructions. He would like the audience to see both his typed request and the resulting clicks at once, and he has been planning to stitch two screen recordings together.

Anthropic's reference implementation of computer use, titled the Claude Computer Use Demo, already presents both views. Computer use is the form of tool use in which Claude requests interactions with a computer interface. After the Docker container from the Anthropic quickstarts repository starts, the demo shows a chat interface on the left for talking to Claude. On the right is a browser environment, running Firefox, where Claude interacts with web pages and applications.

Carlos types on the left and watches the right. The chat panel also warns never to give access to sensitive accounts or data.